The notes file, `notes.md`, in the solo skill of Anthropic's math-proof plugin exists because of output limits. According to the skill, each message has a bounded output allowance that also covers private reasoning and is far smaller than a hard problem deserves. It warns that a message spent entirely on reasoning gets cut off, that only written material is guaranteed to carry into the next message, and that unwritten reasoning should be assumed lost.